The recommended example count for few-shot prompting, where a prompt includes samples to guide the output, is 3–5 for best results. This holds for current Claude models, including Claude 4.6 and later models and Claude Haiku 4.5. Claude can also help build the set. It can be asked to evaluate existing examples for relevance and diversity, or to generate additional examples based on the initial ones.